**Why an entire Claude API batch can fail over one request**

Suppose a batch submitted to the Claude API is rejected in full with a 400 `invalid_request_error`, and the text reads ``requests[{index}] (custom_id='{custom_id}'): The `fallbacks` parameter is not supported for batch requests.`` At least one request inside it asked for refusals to be retried on a different model. A single such request is enough to block all the others. The field responsible is `fallbacks`, which belongs to server-side fallback (beta header `server-side-fallback-2026-07-01`) and can't be used in batches.